`claude-opus-4-8` (Claude Opus 4.8) can be deployed on Microsoft Foundry as Hosted on Azure or as Hosted on Anthropic. It is one of eight models with both options. The other Opus models in that group are `claude-opus-5-5` and `claude-opus-5`. The Sonnet members are `claude-sonnet-5-6`, `claude-sonnet-5-5` and `claude-sonnet-5`, and the Haiku members are `claude-haiku-5-5` and `claude-haiku-4-5`. No other Claude model on Foundry offers Azure hosting.